**Questions about reviewing a shared sheet in Claude Sheets**

Claude Sheets is Claude's built-in spreadsheet, in beta on Pro, Max, Ultra, Team, and Enterprise plans.

*How can I tell what Claude changed?*
Every edit by Claude gets an outline as it lands. Claude's work can include new tabs, cross-tab formulas, formatting, conditional formatting, dropdowns, checkboxes, and charts. Because formulas stay in their cells, you can inspect the calculation behind each number.

*Who edited this row, and when?*
Choose "View history" from a cell's right-click menu. It lists recent edits to that cell or its row, along with the editor and the time.

*Will sorting rearrange the sheet for everyone?*
You choose. Sorting and filtering can each apply to you alone or to all users of the sheet. The sort menu opens from a right-click on a cell, and "Custom sort" handles several columns.

*Can I show only some rows?*
Right-click a cell inside a table and select "Filter." With edit access you can also type a description of the rows, such as "overdue" or "top 10 by revenue."

*A total looks wrong. What are my options?*
Editors can select the cells, right-click, and pick "Ask Claude," or request a change from Claude. They can also correct it by hand, since Claude Sheets has over 250 functions for formulas. A comment on the cell raises the question with teammates, and checking "Send to Claude" sends it to Claude. Comments aren't available to people outside your organization.